**No approvals in my app. Any other reason to skip the Go tool runner?**

There are two reasons to choose a manual loop and one case that forces it. In Anthropic's Go SDK for the Claude API, custom logging and conditional execution of tool calls both justify a loop you write yourself, alongside human approval. Async tools leave no choice, because the tool runner doesn't support them.

Outside those cases, use the tool runner (`BetaToolRunner`, in beta), which runs the tool use loop automatically and is recommended over the manual loop. If all you need is to inspect or validate messages, you can stay on the runner and step it with `NextMessage()` or `All()`.